If every Auto mode turn fails in Claude Desktop on an LLM gateway, each request asking for the model provider's review is likely hitting an error that doesn't let Claude Code's built-in safety check take over. Examples are `401`, `404` and `413`. A `500` or `502` has the same effect when its response carries a `request-id` header, because the session counts it as coming from the provider itself. For none of these errors does the session try again with the review request left out.